The example form in the co-browsing guide of the Zoom plugin for Claude (anthropics/knowledge-work-plugins) has four inputs, and two of them, SSN and account number, are kept out of the support agent's view. Each of those two carries a marker class, for instance:

```html
<input name="ssn" class="pii-mask" placeholder="SSN">
```

The name and email inputs have no such class. For the marker to take effect, the customer page tells the Zoom Cobrowse SDK which selector to mask through the setting `piiMask: { maskType: "custom_input", maskCssSelectors: ".pii-mask" }`.